**I figured `baseline` was just a reference point, so I only ran my Claude app's eval for `v1`. Does `baseline/` need its own scores too?**

Yes. The claude-api skill's report builder expects `results.jsonl` in every variant directory, and `baseline` is a variant like any other. The file has one JSON object per case and carries the per-case scores, the perf measurements (such as `latency_s` and `usage`) and the `tags`. A variant without it has no data in the report, so your baseline currently gives `v1` nothing to be compared against.

Run the eval against the unchanged app and write the output to `baseline/results.jsonl`. Save the transcripts under `traces/` in the same run, since every variant needs those as well.